When two credentials are present in the environment, the API key wins. Both the Anthropic SDK and the `ant` CLI send the value of `ANTHROPIC_API_KEY` whenever it is set alongside a token. This matters for anyone managing Claude Platform workspace members through the Admin API from a shell that still has an everyday key exported. Clear the key variable, and the `org:admin` access token stored in `ANTHROPIC_AUTH_TOKEN` becomes the credential for the request.